**The Errors tab in `/plugin` shows `Plugin directory not found at path: <path>`. The plugin is enabled, so what's missing?**

The plugin's folder inside its marketplace is missing. A marketplace, the catalog that Claude Code installs plugins from, can list a plugin by a relative path such as `./plugins/my-plugin`. The **Errors** tab in `/plugin` shows this message for an enabled plugin listed that way when no directory exists at that path inside the marketplace.

Who fixes it depends on who maintains the marketplace. If you do, correct the `source` path in the plugin's entry or restore the folder. If someone else does, report the message to the marketplace owner.